A developer named Tomás is starting a new translation service and wants its own area in his company's Claude Console organization, apart from the other projects. He asks a colleague who can set that up.

What Tomás needs is a new Workspace, a space within a Console organization that separates API resources by use case. Only Organization Admins can create one, and Tomás is not an Admin, so he asks Hana, who is. She follows these steps:

1. Log in to the Claude Console and open the Workspaces page at platform.claude.com/settings/workspaces.
2. Click "Create workspace," which opens platform.claude.com/settings/workspaces/new.
3. Enter a name, such as "Translation," and select a color. The color helps identify the Workspace in the Console.
4. Click "Create workspace" again to finalize it.

The new Workspace then appears in the list of Workspaces.